`None` in the Python SDK, or `null` in a request body, makes a Slack channel or workspace inherit a Claude Tag setting again. Omitting the setting does something else: it keeps its value. Two cases deserve a check first when using the Claude Tag API (beta, Claude Enterprise only). Clearing a stored `false` can turn Claude on. Clearing a guest policy of `restrict` can let Claude answer while a Slack guest is in the channel.

```python
client = anthropic.Anthropic()

channel = client.beta.organization.claude_tag.slack_channels.update(
    "slch_011CZkZmRt4vNq8sHbYw2KdX",
    settings={"instructions": None},
)
```